**Should `redirectHost` be `localhost` for Claude Desktop bootstrap sign-in?**

*I assumed `localhost` and `127.0.0.1` are interchangeable, so I was going to pick `localhost` because it reads better.*

Choose according to what your identity provider has registered. `redirectHost` is a field in `bootstrapOidc`, the Claude Desktop key that configures OpenID Connect sign-in to a bootstrap server, and it accepts one of two values: `127.0.0.1` or `localhost`. Use `localhost` only if the redirect URI registered at your identity provider specifies it. When you also fix the port with `redirectPort`, the registered URI is `http://127.0.0.1:<port>/callback`, or `http://localhost:<port>/callback` when `redirectHost` is `localhost`.